# Decision guide: which proxy does a Code session use?

In Claude Desktop on 3P, the route of a Code session depends on where the agent (the Claude Code engine behind the session) runs. "Pinned key" below means the managed configuration key `egressProxyUrl` or `egressProxyPacUrl`.

**Is the session local?** Inference requests travel through a single proxy, the one resolved for your inference endpoint. It comes from the pinned key or from the OS. If you deployed Claude Code managed settings, inference follows those. The agent's web fetches, plugin installs, and own remote MCP connections share that proxy.

**Does the app fetch or push with Git for that local session?** Starting with Claude Desktop 20.24353.0, the Git fetches and pushes that the app itself makes over HTTP or HTTPS use the pinned key when one is set. Claude Code managed settings rank above the pinned key for this traffic.

**Is the session in Windows Subsystem for Linux (WSL)?** From version 20.24353.0, the agent uses the pinned key if you set one, with two exceptions:

- The WSL distribution has its own proxy setting.
- The pinned proxy is at a loopback address.

A proxy that intercepts TLS adds a step, because its root certificate has to be installed in the distribution.

**Is it an SSH remote Code session?** Then configure the remote host and not the device. The agent receives no proxy from the device: the pinned key, the OS proxy settings, and proxy variables from the device's Claude Code managed settings are all left behind. Traffic follows the host's own network route, together with any Claude Code managed settings present on that host.